`CRAWL.md` in the fraud-detection skill of Anthropic's healthcare plugin ends each tick (one pass of the state Medicaid policy crawl) with a commit step. Claude commits the new `<state>.json` config together with the `STATES.md` checklist, using this message:

```
state-policy: add <ST> scraper config
```

Pushing does not happen on every tick. The file says to push every ~5 states or when stopping.